Tome automates account research with Claude, which enables sales reps to engage accounts faster, according to Anthropic's case study. Sarin Devraj, a Tome executive, put it this way: "Time savings is huge." At the time of the case study, Tome expected to improve key sales metrics such as emails sent, calls made and conversion rates.